**How does my code know there's more to fetch, versus Claude being done or stuck?**

Read the type of `stop_details.resumption`. In Resumable Messages, a beta feature of the Claude API, the value `available` means the turn is paused and a token is ready. While you see it, each round has three steps:

1. Add that response's `content` to the turn's single `assistant` message at the end of `messages`. If no block of the turn is complete, leave `messages` unchanged.
2. Set `resumption.token` to the token from that same response.
3. Send the request again.

Once no `available` token comes back, stop and check `stop_reason`. At a stop such as `end_turn` or `tool_use`, the `resumption` field is absent. Every round is billed, so also stop at your own budget.